**I've heard Block uses Claude Fable 5 to orchestrate migrations of a thousand pull requests. With that much agent-written code flying around, what actually stands between an agent's change and production?**

Two gates, as Bradley Axen, Block's Head of AI Capabilities, described them to Anthropic in October 2026. An AI agent is allowed to make code changes, but each change first has to clear Block's security checks. After that, two humans must approve the deploy. Axen calls this a dual-approval layer, and his claim is that it makes it impossible for an LLM to push changes like merges to main, production deploys, or feature flag changes by itself.